**Q: Claude Code is acting strangely and I can't tell if the cause is a hook, a plugin or something in my CLAUDE.md. Do I have to remove them one at a time?**

Start with safe mode, which tells you whether your customizations are involved at all. Claude Code 2.1.169 (June 8, 2026) added the `--safe-mode` flag for troubleshooting:

```
claude --safe-mode
```

It starts Claude Code with all customizations disabled: CLAUDE.md, plugins, skills, hooks and MCP servers. The same release added the `CLAUDE_CODE_SAFE_MODE` environment variable as another way to turn it on. If the odd behavior disappears in safe mode, one of those customizations is the likely place to look. Keep in mind that your project instructions and MCP tools are unavailable while it is active.